Every few weeks, Bilal, who runs developer tooling for a mid-sized company, needs engineers to see a short notice such as a code freeze date or a pointer to the new style guide. His emails go unread and his chat posts scroll away, yet everyone opens Claude Code each morning.

Claude Code has a setting for putting a notice in front of them at that moment. Version 2.0.32, released November 4, 2025, added the `companyAnnouncements` setting for displaying announcements on startup. Bilal places his message in `companyAnnouncements`, and Claude Code displays it when it starts.

The announcements are shown on startup, so he times his notices with that in mind. The setting did not exist before 2.0.32, and engineers can check their installed release by running `claude --version`.